**Q: About to enable thinking on Claude Haiku 4.5. We currently send `top_k` 40 and `top_p` 0.8 on API version `2023-06-01`. Anything to change first?**

Both settings have to change. On that version, Claude Opus 4.6, Sonnet 4.6, Opus 4.5 and Haiku 4.5 have tighter sampling limits once thinking is on:

| Parameter | Without thinking | With thinking |
| --- | --- | --- |
| `temperature` | 0–1 | Only 1 |
| `top_p` | 0–1 | 0.95–1 |
| `top_k` | 0 or more | Not accepted |

Remove `top_k` entirely, and either drop `top_p` or raise it into the 0.95–1 range. A value outside these limits returns a 400 error. Don't add `temperature` beside `top_p`, because a request with both also returns a 400 error on these models.